# Trust in AI answers as a matter of degree

A person who puts a question to an AI often gets back a reply that sounds sure of itself and is neatly arranged, and the reply may even carry citations. Claude Academy's tutorial "Can you trust what AI tells you?" starts from exactly this kind of answer and asks whether it can be trusted. Confidence, tidy structure and citations do not close the matter, and the tutorial leaves the question open even when all three are present.

The tutorial is a video that runs for 5 minutes, and its subject is how much trust an AI's answers deserve. The phrase "how much" matters here. Asked in its usual form, the question invites one of two replies, "yes" or "no". The video asks viewers to set that pair aside and reframe the question as something more nuanced.

Its image for the reframing is mechanical: trust in AI is "a dial you turn, not a switch you flip." A switch has two positions, which match the "yes" and the "no". A dial has a range of positions, so trust can sit higher for one answer and lower for another.

The video also covers what can be wrong with an answer. It names two ways that AI answers go wrong, and the terms it uses for them are hallucination and sycophancy.